**Q: I'm new to this and want to try Kotlin support in Claude Code. Do I need to install anything on my machine before the Kotlin LSP plugin will work?**

You do. The Kotlin LSP plugin for Claude Code depends on the Kotlin LSP CLI, a command-line tool that you install with this `brew` command:

```
brew install JetBrains/utils/kotlin-lsp
```

The CLI requires Java 17 or later, so check your Java version first; anything older than 17 does not meet the requirement. With the CLI in place, the plugin activates automatically when you work with Kotlin files in Claude Code, and it then provides code suggestions, error diagnostics and refactoring capabilities.